**Controlling cost, latency and context when Claude works from search results**

Retrieved content sent to the Claude Messages API as `search_result` blocks (text paired with a source and title that Claude can cite) can be managed in two ways, depending on whether it repeats or changes.

**Content that repeats: cache it.** When the same result goes out with many requests, prompt caching lets it be reused, which brings down cost and latency on the repeated calls. The marker is `cache_control`, written on the search result block at the same level as `citations`:

```json
{
  "type": "search_result",
  "source": "https://docs.company.com/guide",
  "title": "User Guide",
  "content": [{ "type": "text", "text": "..." }],
  "citations": { "enabled": true },
  "cache_control": { "type": "ephemeral" }
}
```

This block is cacheable and citable at once. The marker does not waive prompt caching's own conditions, including its minimum cacheable lengths.

**Content that changes: trim it.** A custom tool that runs a search and returns `search_result` blocks should send back only the most relevant ones, so that the output does not overflow the context. If the search fails, the tool should answer with an appropriate message.

**Many results already in hand: send them together.** Placing blocks directly in a user message suits batch processing, where multiple search results are handled at once. The same placement is a good way to test citation behavior on a model such as `claude-opus-5-6`, because the content is known in advance. This top-level option exists in the Messages API only; Managed Agents takes search results solely in tool results.